One sequencing mistake can block a whole Claude Platform organization from creating workspaces that keep Sealed Safety Data (prompts, responses and model reasoning, encrypted in Anthropic's format). The mistake is demanding a customer-managed key before one is registered, or demanding customer-owned storage before a bucket is added. The requirement is set in **Policy for new workspaces**, part of the Enterprise Frontier Safeguards beta, so finish registering the key and adding the bucket before you edit that policy to require them.